**Our style guide says camelCase. OK to write `trainIds` in the hillclimb state?**

*Also planning to put the folder in `tools/`. We're starting `/claude-api hillclimb` from scratch with the default layout.*

Moving the folder is fine; renaming the field is not. The working directory that holds the loop's state and results can go wherever suits your repo, and `.claude/hillclimb/<flow-name>/` is just a reasonable default location.

Inside it, the names are fixed. The report generator reads the tree directly, which makes file names and field names an exact contract. Keep `_state.json`, `baseline/`, `v1/`, `results.jsonl` and `summary.json` spelled that way, and write the train split's ids as `train_ids`:

```json
{ "train_ids": ["case_01"], "test_ids": ["case_02"] }
```